Students write on tier worksheets and an adult reads the teacher plan, and that difference in use sends them to different formats: Design pages on a Design canvas for every worksheet, and a Claude Doc for the plan. The split depends on Claude Docs functionality being available. If it is missing, the plan joins the worksheets and all documents are built as Design pages. Claude gets this direction from the `k12-lesson-differentiation` skill in Anthropic's k12-teacher-skills repository.